Marta, a freelance translator, had come to lean on Claude for much of her working week. She could not say where those hours went, and she wanted a way to look back at her habits and to put some limits around them.

An entry in the Claude changelog dated July 9, 2026 speaks to both wishes. It announced Reflect, a monthly recap of how a person uses Claude, released in beta. Reflect shows a user's topics, busiest day and working patterns. The same entry said that users can now set break reminders and quiet hours.

The changelog lists the entry under the product Claude and the account type Individual. For Marta, Reflect handles the looking back, and the reminders and quiet hours are the settings for pauses and time away.